**How should I register Idira SWA as an issuer on Claude Platform? Which key mode?**

Use `discovery` mode. The federation issuer for Idira Secure Workload Access (SWA) pairs your trust domain's issuer URL with a `jwks` object whose `type` is `discovery`:

```json
{
  "name": "swa-prod",
  "issuer_url": "https://acme.secretsmgr.cyberark.cloud/api/swa/trust-domains/prod.example.com",
  "jwks": { "type": "discovery" }
}
```

Swap `acme` for your tenant subdomain and `prod.example.com` for your trust domain. The `issuer_url` value has no `/.well-known/openid-configuration` suffix. These values apply to Workload Identity Federation whether you enter them in the Claude Console wizard, under Custom OIDC, or send them to the Admin API.